A startup's finance lead shows a five-year table to a board member, who asks which columns are real results and which are forecasts. The headers give only years.

Letter suffixes settle the question. The content mapping reference (`slide-templates.md`) in the pitch-deck skill of the Pitch Agent plugin, in Anthropic's anthropics/financial-services GitHub repository, sets this formatting principle for financial summary slides: "Clearly distinguish historical (A) from projected (E) data." A marks actuals and E marks estimates. Its example column headers are:

```
Metric | FY[Year-2] | FY[Year-1] | FY[Year]A | FY[Year+1]E | FY[Year+2]E
```

The example runs from two earlier fiscal years, through the year marked A, to two projected years marked E. One of the slide's verification questions asks whether historical and projected periods are clearly labeled, and the finance lead relabels the headers so that the answer is yes.